Late in long debugging sessions, Annika tends to flip models on impulse and then remembers how much conversation gets re-sent. A sticky note on her monitor has not helped.

Claude Code v2.1.251 or later can stop and ask her. A `PreModelSwitch` hook runs before the requested switch, and its input includes `context_tokens`, the number of tokens the next request re-sends as its prompt. Her hook reads that number, works it into a message, and returns JSON like this:

```json
{
  "hookSpecificOutput": {
    "hookEventName": "PreModelSwitch",
    "permissionDecision": "ask",
    "permissionDecisionReason": "Switching now re-sends about 180k tokens to the new model. Continue?"
  }
}
```

The `"ask"` value prompts her to confirm, and the reason text is shown in that prompt. The prompt can appear only for `/model` in an interactive session. On other surfaces, such as `/config` or `-p` mode, Claude Code treats `"ask"` as a refusal.